**`prompts/list`, `prompts/get` and `logging/setLevel`**

In the MCP Inspector CLI client, `prompts/list` takes no companion flags. `prompts/get` requires `--prompt-name` and optionally accepts `--prompt-args`, written as `key=value`. `logging/setLevel` requires `--log-level` and belongs to the legacy protocol era only, because modern Model Context Protocol servers opt in per request instead. Angle brackets below mark a value to fill in.

```bash
mcp-inspector --cli node build/index.js --method prompts/get --prompt-name <name> --prompt-args price=1.50
```